`Helps with documents` is a `description` value to avoid in an Agent Skill because it is vague. Claude relies on this `SKILL.md` frontmatter field to select a Skill, and those three words name no format, no operation and no trigger. Anthropic's PDF Processing Skill gives an effective counterexample:

```yaml
description: Extract text and tables from PDF files, fill forms, merge documents. Use when working with PDF files or when the user mentions PDFs, forms, or document extraction.
```

It lists concrete operations first and the occasions for use afterward.